**Timeline of a Flutter video session built on the Zoom Video SDK**

Flutter Video Sessions is a use case in the partner-built Zoom plugin for Claude, found in the GitHub repository anthropics/knowledge-work-plugins. It is the path the plugin offers to developers who are creating custom real-time video sessions in a Flutter mobile app, and it lays out a typical flow in four stages.

**Stage one, on the server.** The backend signs a short-lived Video SDK JWT (JSON Web Token). This is the only stage assigned to the backend; the remaining three belong to the app.

**Stage two, setup in the app.** The Flutter app initializes the SDK and binds its event listeners. Both happen before the app joins anything.

**Stage three, the live session.** The app joins the session, then activates media and helpers.

**Stage four, teardown.** The app leaves the session and cleans up explicitly.

Two of the plugin's skills are chained together for this work. The chain starts with the `video-sdk/flutter` skill and continues with the `zoom-oauth` skill. For further reading, the use case also points to three references: the Flutter Video SDK Skill, the Lifecycle Workflow and the Session Join Pattern.